**When our redirect gets `access_denied` during Sign in with Claude, we show "You declined to sign in." A reviewer says that's wrong. Doesn't that error always mean the user said no?**

Your reviewer is right. For signing in with Claude (in beta), `access_denied` on the redirect covers two situations: the person declined, or the person can't approve this request. Some people can't approve any sign-in request at all, so a message that blames them for declining can be false.

Write the message so that it explains that the sign-in didn't complete, without assuming that the person declined. Then offer another way to log in to your app, so that someone who can't approve the request still has a route in.